Four activities, carried out iteratively, make up the way an AI assistant is said to answer a user's data questions: exploring, validating, analyzing and visualizing. In doing them the assistant "acts like a data analyst". Both the phrase and the claim come from the Claude marketplace listing for MotherDuck, the integration that connects AI assistants to a MotherDuck data warehouse.